**Q: If I connect Ordinal to Claude, does Claude get to act on all of my company's Ordinal workspaces, including ones I was never added to?**

No. With the Ordinal connector from the Claude marketplace, Claude only acts on workspaces that you already have access to in Ordinal, the LinkedIn-first social media platform for B2B teams. Claude signs in through your own Ordinal account. A workspace that your account can't access in Ordinal is therefore outside what Claude acts on through the connector. If your account has access to one team's workspace and not another's, Claude works in the first one only.